**Creating a Managed Agents agent without web access tools (Python)**

Reviewing contracts doesn't use the web, so a contract-review agent has no need to search or fetch pages. In Claude Managed Agents, currently in beta, you can include the agent toolset and still turn off those two tools. Name `web_search` and `web_fetch` in the `configs` list of `agent_toolset_20260401` and mark each as not enabled, as this Python SDK call does.

```python
agent = client.beta.agents.create(
    name="Contract Reviewer",
    model="claude-opus-5-6",
    tools=[
        {
            "type": "agent_toolset_20260401",
            "configs": [
                {"name": "web_search", "enabled": False},
                {"name": "web_fetch", "enabled": False},
            ],
        },
    ],
)
```